Marcus, a backend developer, doubts that a coding agent can know details such as where files get mounted or which header to send. Anthropic's "Ship Your First Managed Agent" workshop supplies them in `agent.py`. That file holds stub functions, placeholders that `raise NotImplementedError`, grouped into four parts. Their comments give the exact call shapes and the values that cannot be looked up: model constants, mount paths and the beta header. The workshop's `AGENTS.md` tells the coding agent to use them as written.

Scope is limited as well. For a requested part, the coding agent implements only that part's functions, plus the small additions that the comments name in earlier functions: the roster in `setup_agent()`, the memory resources in `start_session()` and the second skill.